A buy-side analyst opens a valuation from another team and finds the what-if grids half empty, with a note telling the reader to fill them in, and a few cells estimated by scaling the base price. He asks whether a model built with Claude would look the same.

The dcf-model skill in Anthropic's financial-services repository rules out both shortcuts. Every cell in the sensitivity tables, typically 3 tables × 25 cells = 75, must hold a formula that recalculates the full discounted cash flow valuation for that cell's combination of assumptions. Placeholder text, linear approximations and manual steps are all prohibited. To fill that many cells, the skill tells Claude to write the formulas programmatically with openpyxl loops, or with Office JS loops when working inside Excel.